Signing the Zoom Video SDK token, a JSON Web Token (JWT), calls for a secret, and in an iOS integration that secret is needed on the server only. The partner-built Zoom plugin for Claude, kept in Anthropic's knowledge-work-plugins repository, records this in the iOS environment variables reference of its video-sdk skill. There the variable assigned to JWT signing, required but limited to the server, is `ZOOM_VIDEO_SDK_SECRET`.